Anthropic's Rust SDK worked with several cloud platforms from the day of its public beta launch, December 16, 2026. In addition to the Claude API, it supported:

- Amazon Bedrock
- Claude Platform on AWS
- Claude Models on Google Cloud (Anthropic managed)
- Claude Models on Google Cloud (Google managed)
- Microsoft Foundry

The SDK was still pre-1.0, so minor releases could include breaking changes until version 1.0.